The audience field on a Workload Identity Federation rule for Anthropic's MCP tunnel Helm chart (Claude Platform, research preview) has to equal the chart's audience byte-for-byte, or authentication fails. The defaults disagree: the chart uses `api.anthropic.com` with no scheme, while the Claude Console's rule form suggests `https://api.anthropic.com`. One fix is to type `api.anthropic.com` into the rule. The other is to keep the Console's suggestion and change the chart in `values.yaml`:

```yaml
api:
  wif:
    audience: "https://api.anthropic.com"
```